**Three builder chains for a Java service with slow Claude tools**

Everything a Java service must configure to reply early to a long tool call, and finish it in a later message, follows the builder pattern. One chain marks the first result as still in progress, another produces the tool entry that lets Claude wait up to 600 seconds at a time, and a third creates a client with 10 retries. The Claude Messages API calls this feature async tools.

```java
// on ToolResultBlockParam.builder()
.status(ToolResultBlockParam.Status.RUNNING)

ToolUnion.ofWaitTool20261101(WaitTool20261101.builder().maxWaitSeconds(600L).build())

AnthropicOkHttpClient.builder().fromEnv().maxRetries(10).build()
```